**One handler for all custom tool calls: run the function, return the output. Good enough for Claude Managed Agents in Rust?**

That handler is right for just one of three cases. A custom tool is one that your code executes, and each `AgentCustomToolUse` event (beta) has an `evaluated_permission` that decides your move:

- **`Allow`:** run the tool and send `user_custom_tool_result(&call.id, output)`, where `output` is a `String`.
- **`Ask`:** don't run it yet. Send a `user_tool_confirmation`. If you allowed the call, run it only once the server echoes that confirmation on the stream.
- **`Deny`:** send nothing at all, because the server answers this call itself.

The `Allow` path looks like this, with your own `run_custom_tool` and a `send` helper that posts one event to the session:

```rust
let output: String = run_custom_tool(&call.name, &call.input);
send(BetaManagedAgentsEventParams::user_custom_tool_result(&call.id, output)).await?;
```